To guess how much of each reply went to reasoning, the author of a crossword-clue generator counts the words in the visible answer and subtracts them from the output total. The estimate is rough, and he wants a real number.

The Claude Messages API reports it directly. With adaptive thinking, where Claude determines for each request whether to think and how much, the response's `usage` object holds the count. The field is `thinking_tokens`, and it sits inside `output_tokens_details`:

```json
{
  "usage": {
    "output_tokens": 505,
    "output_tokens_details": {
      "thinking_tokens": 163
    }
  }
}
```

In this example response, `output_tokens` is 505 and `thinking_tokens` is 163. He can drop the word-counting workaround and log that nested field for each clue request. Because the decision to think starts over on every request, a sample of real traffic says more than a single response does.